**Agentic search in the Claude Agent SDK**

Agentic search is the approach in which Claude itself decides how to bring information from the file system into its context. Anthropic's September 29, 2025 article on the Claude Agent SDK says that when Claude encounters large files, such as logs or user-uploaded files, it chooses how to load them by using bash scripts like `grep` and `tail`. The agent's folder and file structure thereby becomes a form of context engineering. This serves Anthropic's point that an agent needs more than a prompt and must be able to fetch and update its own context.